A controller at a token foundation is about to turn on complete lot history for one transaction, and she asks whether the switch touches anything besides that display. Her colleagues are working from the current cost figures for the same asset.

It does. According to the tres-cost-basis skill in the TRES Finance plugin for Claude Code, the mutation `setFullCostBasisInventoryConfiguration`, which toggles full inventory saving so that old lots are not trimmed, has two further effects. It deletes the existing cost basis records for the affected asset, and it triggers a recalculation automatically.

The call takes `subTransactionId` and `enableFullInventory`, yet the deletion is described as covering the affected asset's records. As with every TRES Finance mutation, the skill tells Claude to confirm with the user before executing it.